Marisol, who automates lab reports at a university, put a fixed sleep at the top of her script so the agent's tool connections would be ready before the first question. She configures those connections in code with the Claude Agent SDK.

The SDK already waits. Her tools come from Model Context Protocol (MCP) servers passed in `options.mcpServers`. By default, for a stdio, HTTP, or SSE server there, the first turn waits until the server connects or fails, and the connection times out after `MCP_TIMEOUT`, 30 seconds by default. This rule excludes an HTTP or SSE server with a cached tool list, which causes no wait, and a server providing the `permissionPromptToolName` tool, which has its own rule.

For an in-process SDK server, one that executes inside her application, the first turn waits until it connects and lists its tools. Each connect attempt times out after `MCP_TIMEOUT`.